**OK, I've converted my MCP tools with Anthropic's helpers. Where do they go next, and what's that method called outside Python?**

They go to the Anthropic SDK's tool runner, which sits in the beta namespace and handles tool execution automatically. The client-side helpers convert Model Context Protocol (MCP) tools into Claude API tools for exactly this use. The method name follows each language's style:

| Language | Tool runner |
| --- | --- |
| Python | `client.beta.messages.tool_runner()` |
| TypeScript | `client.beta.messages.toolRunner()` |
| Java | `client.beta().messages().toolRunner()` |
| PHP | `$client->beta->messages->toolRunner()` |
| C# | `client.Beta.Messages.ToolRunner()` |
| Go | `client.Beta.Messages.NewToolRunner()` |

Watch the last two rows, since Go adds a `New` prefix that C# lacks. In Python with the `AsyncAnthropic` client, pass the converted tools in `tools`, along with `model`, `max_tokens` and `messages`, then call `await runner.until_done()` on the returned runner for the final message.